**Why a simple chat script finds no thinking failures**

An agent on the Claude API might answer a run of ordinary questions in testing without trouble, then hit the "bound to a different conversation" 400 error once it resumes a saved session or compacts its history. The test never reached that code. Resuming and compacting, along with adding tools late, changing instructions, and switching models, are the session types worth exercising on a preserved-thinking model like `claude-fable-5-2`. Plain turns don't reach the code whose edits before a thinking block are caught by the prefix check.